Two things bother Ingrid, who looks after a small charity's mail automation: she can't tell in the inbox which receipts were processed, and her script throws unhandled errors on odd messages.

The Finance Email Tracker handles both. It is an example listener (a TypeScript script run on received mail) in the UI State and Components Specification for the email-agent demo in anthropics/claude-agent-sdk-demos. Once the state is saved, it applies two labels and reports them:

```typescript
try {
  // classify, update and save state ...
  await context.addLabel(email.messageId, 'Finance');
  await context.addLabel(email.messageId, `Finance/${classification.category}`);
  return {
    executed: true,
    reason: `Tracked ${classification.type} of $${classification.amount} in ${classification.category}`,
    actions: [`labeled:Finance`, `labeled:Finance/${classification.category}`]
  };
} catch (error) {
  return { executed: false, reason: `Error: ${(error as Error).message}` };
}
```

The labels are `Finance` and `Finance/<category>`, mirrored in `actions` with a `labeled:` prefix. A try/catch wraps the handler body, so a failure becomes `executed: false` with the error message in `reason`.